Yuki, a solo developer, has spent three evenings polishing eight test questions for her Claude-powered recipe assistant, rewording each until it is flawless. She wonders whether to keep refining those eight or to add many rougher ones.

The Claude Cookbook recipe "Building evals" (March 3, 2024) favors adding more. For an eval, which is a set of test prompts with expected answers used to score a model, it says the preference should in general be higher volume and lower quality of questions over very low volume with high quality. This is stated as a general preference. Writing questions by hand takes time, so the recipe also suggests considering Claude for generating them, and it notes that writing questions and golden answers (the reference answers) is typically a one-time fixed cost. Yuki would follow the advice by expanding her set well beyond eight, accepting less polish on each question.